**Plugin hooks and mods in Claude Desktop on 3P**

Hooks and mods are parts of a plugin: a hook runs a command, and a mod runs code. When a conversation in Claude Desktop on third-party (3P) loads the plugin, both receive prompts and tool results. They run on the device as the user, outside the sandbox. Requests that they make themselves aren't subject to `allowedEgressHosts`, the list of hosts that sandbox commands can reach, or to the administrator's tool policies.